**Package installs in tasks seem to skip the proxy**

Firewall logs at a retailer show direct connection attempts whenever Claude runs `pip` or `npm` during a task. Hector, the network administrator, needs to see how Claude Desktop on 3P (third-party inference) routes those commands.

They run in the sandboxed shell, the isolated environment where a task's commands execute. Its proxy lines are in `cowork_vm_node.log`, in the same logs directory as `main.log`. Two lines matter:

```
[VM:start] guest egress pinned to fixed proxy at …
[VM:start] PAC fetch from … failed (…); guest connects directly
```

The first means a proxy key was pinned when the sandbox started. For a pinned PAC (proxy auto-configuration) script, it says `PAC script at …` instead. The second means the sandbox's copy of the PAC script was not downloaded, so the sandbox connects directly. Hector finds the second line, which matches his firewall entries.